**Sorting failures into manual and automatic**

Nothing in the Claude Compliance API Security posture response states outright whether a control is manual or automatic. Among controls rated `failed`, two clues settle it. A value looser than recommended belongs to an automatic control and carries the status `review`. A value that misses the recommendation, or a result caused by an attestation the response omits, carries the status `failed`, which either kind can have; there the manual control is the one without a `current_value`. In Python, for one parsed control:

```python
is_failed_manual = control["status"] == "failed" and control["current_value"] is None
```